**Q: I listed an MCP server's resources and expected the file text to be in there, but I only got names and URIs. Where's the content?**

Listing is for discovery, and retrieving contents is a separate call. In the Model Context Protocol (MCP) 2026-07-28 specification, a client sends a `resources/read` request with the resource's `uri` in `params`:

```json
{
  "jsonrpc": "2.0",
  "id": 2,
  "method": "resources/read",
  "params": {
    "uri": "file:///project/src/main.rs"
  }
}
```

The URI uniquely identifies the resource, so take it from the entry you want and pass it here. The `resources/read` operation supports caching. For brevity this example leaves out the `_meta` request metadata, but your client MUST include the required `_meta` fields on every request.